**How to turn "AI Fluency for small businesses" into a workflow and a policy**

The Claude Academy course "AI Fluency for small businesses" leaves learners with two working products: a repeatable AI-augmented workflow and an AI use policy. Both draw on the 4D Framework, made up of Delegation, Description, Discernment, and Diligence. The steps below collect the skills involved.

1. **Sort your repetitive tasks.** Decide which ones are good candidates for AI automation and which should remain human-led. The course teaches this decision as a skill of its own.
2. **Check how customer data is handled.** Where the work involves customer data, use the Delegation-Diligence loop, the pairing of those two competencies that the course applies to such data. Practice data hygiene and privacy safeguards whenever sensitive business information goes into an AI tool.
3. **Describe the workflow three ways.** Build it from a Product Description, a Process Description, and a Performance Description so that it can be repeated.
4. **Plan Diligence throughout.** The course has learners plan for Diligence at every stage of the workflow.
5. **Draft the AI use policy.** Keep it short and honest, and make it fit your business and your team. It should address three subjects: transparency, accountability, and concerns about AI dependency.
6. **Use real work.** Apply the full 4D Framework to an actual task taken from your own business operations.

The workflow and the policy are built in the course's final part, "Putting it all together."